# Service accounts in the Claude API and what an update can change

A service account in the Claude API is a named non-human identity that belongs to the caller's organization. It is a pure identity, made of a name and an organization. Authorization does not live on the account. It lives on whatever references the account, namely federation rules. A deployment bot called `ci-deploy-bot` is a typical case: the service account says who the bot is, and the federation rules that point at it carry the authorization.

An existing service account is modified with the Update Service Account endpoint:

```
POST /v1/organizations/service_accounts/{service_account_id}
```

The path parameter `service_account_id` is a string that holds the ID of the account to update, for example `svac_01SDCCSbTxrXDpWc1phhtcfK`.

The endpoint can alter exactly two properties, `description` and `organization_role`. The `name` cannot be changed, so an account named `ci-deploy-bot` keeps that name through every update.

A successful call returns a `ServiceAccount` object. The fields in the example response fall into four groups:

| Group | Fields |
|---|---|
| Identity | `id`, `type` (the value `"service_account"`), `name` |
| Mutable properties | `description`, `organization_role` |
| Creation and last update | `created_at`, `created_by_actor_id`, `updated_at`, `updated_by_actor_id` |
| Archiving | `archived_at`, `archived_by_actor_id` |

The response therefore includes `name` even though an update has no way to change it. Of the eleven fields, only the two in the second row correspond to body parameters of the update request.